Reading a Claude Enterprise organization's plugin marketplaces through the Claude API takes a key with one of three scopes. `read:plugins` and `read:org_audit` qualify on an Admin API key. `read:compliance_org_data` qualifies on a Compliance Access Key, but only for as long as the Compliance API is enabled. Whichever key is chosen goes into the request as a bearer token, written `Authorization: Bearer $ANTHROPIC_API_KEY`. These are the credentials for the List Plugin Marketplaces endpoint. Claude Platform (Claude Console) organizations and organizations with HIPAA readiness enabled cannot use the Plugins API that contains it.